**Opening and closing a desktop driver in Python**

A desktop should not shut down while a tool call is using it. In the Claude Python SDK's beta computer toolset, a `close()` override avoids that by calling `super().close()` before releasing your own `self.display` wrapper:

```python
def close(self) -> None:
    super().close()
    self.display.close()
```

The driver, here a subclass named `MyDesktop`, is opened in a `with` block with a `confirm` callback built on your `ask_user` function. It is then handed over as `tools=[desktop]` to `client.beta.messages.tool_runner` on an `Anthropic()` client.

```python
with MyDesktop(display, confirm=lambda context: ask_user(f'Allow the "{context.member}" tool?')) as desktop:
    runner = client.beta.messages.tool_runner(
        model="claude-opus-5-6",
        max_tokens=1024,
        tools=[desktop],
        messages=[{"role": "user", "content": "Open the calculator."}],
    )
    for message in runner:
        print(message)
```